**Getting high effort for one turn with Opus 4.6 in Claude Code**

A Claude Code user who wanted high effort for just the next turn regained a keyword for it on March 4, 2026: version 2.1.68 brought back "ultrathink". It arrived together with a new default. For Max and Team subscribers, Opus 4.6 started at medium effort from that version, a level presented as balancing speed against thoroughness and suiting most tasks. Anyone on those plans who preferred a different effort setting could switch whenever they liked through `/model`.